A contractor at a car-parts wholesaler pasted an admin key into a Helm install last year so that Claude could reach the parts inventory, then deleted it from the values file. The new maintainer assumes the key is gone.

It isn't. For an MCP tunnel in Claude Enterprise installed with a Tunnels API key, Helm keeps the key in its release history Secrets, so anyone able to read those Secrets can recover it from the cluster until it's revoked. Before migrating a research preview tunnel, the maintainer asks someone with the Owner or Primary Owner role to revoke it. The Owner goes to **Organization settings > Tunnels**, finds **Tunnels API**, and clicks **Manage keys**. The same revocation applies after every later use of such a key, not only the first one.